# Runbook: checking whether a Git-backed plugin marketplace picked up a commit

Use this procedure when a change pushed to a repository does not seem to have reached its plugin marketplace. It relies on List Plugin Marketplaces in the Claude API's Plugins API, which is open to Claude Enterprise organizations only and closed to Claude Platform (Claude Console) organizations and organizations with HIPAA readiness enabled.

**Step 1: narrow the list.** Set `source` to `github`, `gitlab` or `public_git`, the three values for marketplaces synchronized from Git. Add `owner_type=organization` for the organization's marketplaces or `owner_type=user` for members' personal ones. The value `manual` selects marketplaces of uploaded Plugins, and `directory`, Anthropic's catalog, never appears in this list.

```bash
curl "https://api.anthropic.com/v1/organizations/plugin_marketplaces?source=gitlab&owner_type=organization" \
    -H 'anthropic-version: 2026-10-21' \
    -H "Authorization: Bearer $ANTHROPIC_API_KEY"
```

**Step 2: read `sync_status`.** It gives the result of the most recent synchronization as `success`, `in_progress`, `failed_content`, `failed_transient`, `failed_auth` or `failed_limits`. Null means that no synchronization has been attempted, which is permanently the case for a `manual` marketplace.

**Step 3: compare `last_sync_read_sha` with the pushed commit.**

- A match shows that an attempt reached the repository and read the commit. Acceptance of the content is a separate question that `sync_status` answers.
- An older commit beside `failed_auth` or `failed_transient` is expected, because attempts with those outcomes do not change the field.
- Null on a repository marketplace means that no attempt has read the repository yet. The field is also null for any marketplace that is not synchronized from a repository.